**Q: My old notes for the Claude for Government Config page don't match the screen anymore. Where did the switches for Design and Slides go?**

They were regrouped on the same page. Release 2026.11.24.1 changed the **Config** page to show the Design and Slides settings together in a new group called **Artifact types**, which sits under **Product availability**. To reach them, open **Config**, go to **Product availability**, and look for **Artifact types**. Notes written before that release won't mention the group, because it didn't exist yet, so update them with that path for both settings.